To prepare an invention disclosure (a written account of an invention) for review without leaving Claude, a user can draft it, validate it, update it and submit it in the chat. Drafting follows an authoring template, and validation checks the draft against the schema. The template is Lightbringer's own, and these steps are available through the Lightbringer plugin in the Claude marketplace once it is connected.